The token is loaded and the address is right, yet a coffee roaster's wholesale-ordering agent keeps handing the company's model relay the old Claude API key. The agent runs on a self-hosted Claude Managed Agents server in Kubernetes, under the default `anthropic` provider.

With that provider, the server finds a model gateway through `ANTHROPIC_BASE_URL` and takes the gateway's credential from either `ANTHROPIC_API_KEY` or `ANTHROPIC_AUTH_TOKEN`. The developer added `ANTHROPIC_AUTH_TOKEN` and left `ANTHROPIC_API_KEY` in place. When both exist, the server sends the key to the gateway instead of the token.

The fix is to remove `ANTHROPIC_API_KEY`, which should have gone in the same change that introduced the token. On Kubernetes, it sits in the `cma-server-upstream` Secret, which has another name if the server values file has `earlierNames: true`. A Docker Compose install keeps the key in `.env`.